Skill data on Claude Platform is kept according to the standard retention policy. A developer who lists entries under `container.skills` in a Messages API request should expect that handling, because the feature involved, Agent Skills through the API, does not qualify for zero data retention (ZDR). These Skills are folders of instructions, scripts, and resources that give Claude added capabilities.